**Accountability for Claude's automated work**

Accountability in a Claude deployment stays with the organization's people, even when the work is automated. Two cases show the rule: a champion (an internal adopter who builds workflows for a team) publishes a skill, or a scheduled task posts a digest to a shared channel. In both, someone at the organization owns the output, meaning that this person can explain it, defend it and fix it. The leader directing the rollout also keeps ownership of it after automation begins.